Microsoft Foundry was treated as a special case when Anthropic announced the retirement of Claude Opus 4.5 on November 23, 2026. The standard date in that notice was January 22, 2027. An Azure subscription that sent requests to Claude Opus 4.5 (`claude-opus-4-5-20251101`) before January 22, 2027 was given until February 22, 2027. The extension depended on that earlier usage, so every other Azure subscription stayed on January 22, 2027. Once a model is retired, requests to it fail.